Finding out which of your end users was behind a given Claude API span requires sending that user's ID with the request. Two limits apply. An ID with an email address in it gets dropped by the API, so it has to be opaque. Also, nothing is set if your organization has a HIPAA or FERPA data-handling restriction with Anthropic. Otherwise, the ID goes in as OpenTelemetry baggage, one key-value pair in the request's W3C `baggage` header, and both the key and the resulting span attribute are named `user.id`.